Upload sizes for a pest-control advice line keep growing in one customer's chat. The Go service asks for `claude-opus-5-6`, but turn after turn is written by its backup model.

On the Claude API, server-side fallback works with message threads (beta, header `message-threads-2026-08-12`), yet the API stores no turn that a fallback model wrote. While those answers keep coming, the SDK thread helper sends the full conversation in a new create request every turn. Short continue requests resume only after the requested model responds.

The helper won't switch models by itself. To move the chat, start a new thread from `thread.Params`, set `model` to the one named in the `fallback_message` entry of `usage.iterations`, and omit `fallbacks`. The API stores that thread at once. Use parameters that the fallback model accepts, because values copied from the first request might be rejected.